A new model is announced with impressive leaderboard numbers, and Femi, who annotates metabolomics data, has no idea whether switching would help him. He has spent whole afternoons trying ad hoc prompts without reaching a conclusion.

Claude Academy's AI Fluency for Scientists (beta) course recommends building a personal benchmark for this. New models come out often, and their public scores say little about one scientist's own work. The course gives a repeatable way to measure whether AI is getting better at the tasks a person cares about, and to decide in advance what to do when it is. Learners build a five-task benchmark, so when a new model comes out Femi could tell in minutes whether it is better at his work.